A podcast network labels its Claude projects by show. A producer picks up a series called "Night Trains", and the labeling call is rejected with status `400`, even though the same call succeeds for the network's other shows.

The response's `error.details.error_code` reads `tag_value_not_on_list`. In the Admin API for project tags (beta, header `ce-project-tags-2026-10-09`), some tag keys take only values from their own list. This code means that the key works that way and that the value sent isn't active on the list.

The next step depends on the show's history. If "Night Trains" was never listed, the developer adds it to the key's list and then sets the tag again. If the show ran years ago and its value was archived, an owner has to restore it first. Checking which case applies tells the developer whether to add the value or to ask an owner.